`getMediaStream()` in the Zoom Video SDK for Web only works after `join()` has completed. Calling it earlier causes a silent failure, in which video does not display and no error appears. The Zoom plugin's web reference in anthropics/knowledge-work-plugins says the solution is to follow the SDK lifecycle order exactly:

```javascript
import ZoomVideo from '@zoom/videosdk';

const client = ZoomVideo.createClient();
await client.init('en-US', 'Global', { patchJsMedia: true });
await client.join(topic, signature, userName, password);

// CRITICAL: getMediaStream() ONLY works AFTER join()
const stream = client.getMediaStream();
await stream.startVideo();
```